**Q: Our team runs on AWS, and a sister team is looking at Vertex. A colleague says the Anthropic Java SDK only gained cloud platform support in the 2.x line. Is that right?**

Your colleague has the timing wrong. Amazon Bedrock and Vertex support arrived in the Anthropic Java SDK well before 1.0, in version 0.6.0 on 2025-03-05. That release also added API support for disabling tool calls. The 2.x line extended the platform support later: 2.2.0 (2025-07-18) added the Vertex global region endpoint, and 2.7.0 (2025-09-10) added Bedrock authorization using API keys. If you upgrade from a version before 0.6.0, note that 0.6.0 also had a breaking change, a refactor of the multipart form-data implementation.